# Decision guide: which Zoom app does an RTMS project need?

Zoom Realtime Media Streams (RTMS) works with several Zoom products, and the product decides the app type, the events and the way streaming begins. This guide follows the RTMS quickstart in the partner-built Zoom plugin for Claude. Whatever the product, the project needs Node.js 20.3.0 or later (24 LTS recommended), a configured webhook endpoint and a server for WebSocket connections.

**If the media comes from meetings or webinars,** build a General App. At marketplace.zoom.us, click Develop → Build App and choose General App → User-Managed. Under Features → Access, turn on Enable Event Subscription, then add `meeting.rtms_started` and `meeting.rtms_stopped`. Add `webinar.rtms_started` and `webinar.rtms_stopped` only if webinars are used. RTMS can then be started from the Zoom client, the REST API, the Zoom App SDK, or autostart in zoom.us settings.

**If the media comes from Video SDK sessions,** choose Video SDK App at the same Build App step. Its events are `session.rtms_started` and `session.rtms_stopped`. Authentication uses the SDK Key and SDK Secret, not OAuth credentials. A session has two ways to start RTMS: the Video SDK client or the REST API.

**If the media comes from Zoom Contact Center Voice,** an approved Contact Center / RTMS integration is required. Both the start flow and the events are specific to that product.

One rule holds across the products: RTMS must be started for each meeting, webinar or session.